A regulatory affairs manager at a company with both a drug and a device in trials wants the protocol to state who notifies the federal regulator after a serious event, and on what deadlines.

Anthropic's clinical-trial-protocol skill assigns FDA safety reporting to the sponsor. For drugs, the sponsor submits IND Safety Reports (21 CFR 312.32); for devices, it submits IDE reports (21 CFR 812.150). IND is the skill's pathway for drugs and IDE its pathway for medical devices. The timelines that the skill gives for serious adverse events (SAEs) are:

- Fatal or life-threatening unexpected related SAEs: 7 calendar days for the initial report, 15 days for follow-up
- Other unexpected related SAEs: 15 calendar days
- A summary of SAEs in the IND/IDE annual report

The skill's own disclaimer applies to these drafts: they are preliminary, are not regulatory advice, and do not substitute for FDA Pre-Submission meetings or legal review.